**Q: I'm the architect on our first agent rollout. What order of work does Anthropic suggest, and is there anything I should be asking at every design review?**

For architects and engineers, Anthropic's guide "Zero Trust for AI Agents" gives a sequence. Start at Foundation, the first tier of its three-tier framework. Validate your controls. Then advance through the tiers as your deployments scale. On design reviews, the guide says to treat the "impossible vs. tedious" test as a standing design review question, meaning one that is raised routinely. It adds that the threats will evolve and that defenses should evolve as well.